Two of the options behind the thinking `display` field on the Claude API map to two kinds of interface. The readable summary of the model's thinking suits a chat UI. The short progress notes written between tool calls suit an agent UI, and only some models write them. The summary carries a caveat: on some models it is delivered only once thinking has ended, in which case it fills none of the wait. The thinking documentation gives the values, models and defaults.